Kwame works on a web app from his laptop some days and in Claude Code cloud sessions on others. Two chores keep coming up: the cloud machine lacks a shell linter he relies on, and `npm install` has to be run wherever he opens the project. He has been asking Claude to do both by hand.

The two chores belong in different places. The linter is about the machine, so it goes in the cloud environment's setup script, a Bash script meant for provisioning the VM with toolchains and CLI tools that aren't pre-installed:

```bash
#!/bin/bash
apt update && apt install -y shellcheck
```

Running `npm install` is project setup that should happen everywhere, so it suits a SessionStart hook, configured in a settings file such as the repository's `.claude/settings.json`. Setup scripts run in cloud sessions only, while SessionStart hooks run in both local and cloud sessions.